**Compacting the `messages` of a request already sent**

`messages` copied exactly from a request you already sent make a safe input for Claude API compaction (beta header `compact-2026-09-04`). The kept turns, those following the compaction block, then start with Claude's reply to that request. This matters on models with preserved thinking such as `claude-mythos-5-2`. The first kept message must have a different role from the last summarized message and can't be a mid-conversation `role: "system"` message. Otherwise the API merges it into the last summarized message, which breaks a condition for kept thinking.